Before accepting a community legal skill, a user gets to read the skill's actual text rather than a condensed version of it. The raw SKILL.md is put in front of them ahead of installation, with no summary taking its place. This read-before-install rule belongs to the Legal Builder Hub, the plugin for discovering and installing community skills in Anthropic's claude-for-legal repository.